**Q: My Electron app with embedded Zoom meetings is misbehaving and I don't know where to begin. Does the Zoom plugin for Claude include any kind of quick checklist?**

It does. The `zoom-meeting-sdk-electron` skill, in the partner-built Zoom plugin of Anthropic's knowledge-work-plugins repository, comes with `RUNBOOK.md`. The skill lists that file under Operations and describes it as a "5-minute preflight and debugging checklist."

Three troubleshooting documents for the Zoom Meeting SDK on Electron accompany the runbook:

```
troubleshooting/common-issues.md
troubleshooting/version-drift.md
troubleshooting/deprecated-and-contradictions.md
```

The first deals with common issues, the second with version drift, and the third with deprecated features and contradictions.